**Q: Does the staircase approach to picking a Claude model and effort level save real money over testing everything?**

It saves cells, and the dollar value depends on what your eval costs. With Claude model tiers as rows and effort notches as columns, the staircase walk moves monotonically from the top-left corner along the boundary of acceptable quality. It visits roughly (tiers + effort notches) cells where a full grid needs (tiers × effort notches), and the ones it skips are the expensive corner. On a cheap eval the saving is small: one measured program's complete grid cost about $20 all-in. In that situation the walk mainly gives you discipline, a search procedure you can pre-register before seeing results.